An operations director is preparing for a partners' meeting and wants a picture of the whole firm, beyond any one lawyer's hours. He has seen attorneys use Claude to summarize time in PointOne, the AI-powered timekeeping and billing-compliance platform for law firms, and wonders whether he can ask for the same thing at a larger scale.

He can if he is an authorized administrator. The PointOne connector for Claude lets authorized administrators request firm-wide summaries. The condition matters because the connector works within the signed-in user's PointOne workspace, and all actions remain subject to that user's permissions, firm settings, ownership restrictions, and ethical walls. Signed in as an authorized administrator, the director asks Claude for a firm-wide summary. The capability is described for authorized administrators, so a colleague without that status should not count on it.